A deputy general counsel insists that a person read every contract the software marks as relevant. His finance partner asks what the software is saving if lawyers still do the reading.

The ai-tool-handoff skill in Anthropic's corporate-legal plugin describes this arrangement as the "full human review of flagged" trust level, one of the levels a team can record in its practice `CLAUDE.md`. The bulk-review tool, such as Luminance or Kira, narrows the universe of documents, and a human then reads every flagged one. In the skill's illustration, 500 documents narrow to 80 that contain change-of-control clauses. A human reads all 80, and the tool has saved the time of reading the 420 clean ones. The saving comes from the documents that nobody has to open.